An embedded-systems programmer faces a timing bug that looks trivial but isn't, and she wants her assistant to slow down on it. Later the same day she has a stack of quick lookups where speed matters more.

With Claude Opus 4.7, which uses adaptive thinking to decide for itself when to think, Anthropic says the thinking rate can be steered by prompting for it directly. For the timing bug, she could add something like:

```
Think carefully and step-by-step before responding; this problem is harder than it looks.
```

For the lookups, something like:

```
Prioritize responding quickly rather than thinking deeply. When in doubt, respond directly.
```

Anthropic warns that the second prompt saves tokens but may lose some accuracy on harder steps, so it fits her simple lookups better than the bug.